The `system` prompt is where you ask Claude for more progress updates, the short notes it writes between tool calls. Name the moments when you want one, such as before the first tool call and at the end. On the Messages API, the notes show when `thinking.display` is `"updates"` and the beta is sent. These Python SDK arguments go to `client.beta.messages.create`:

```python
model="claude-opus-5-5",
thinking={"type": "adaptive", "display": "updates"},
betas=["thinking-display-updates-2026-08-18"],
system="Before each tool call, say what you found and what comes next.",
```